Whether a bot is visible in a Zoom meeting separates two approaches in the Zoom plugin's Linux transcription bot guide. A transcription bot made with the Zoom Meeting SDK for Linux joins as a visible participant, captures raw audio and streams it to a transcription service. For developers who want an invisible bot instead, the guide points to a related use case, Real-time Media Streams (RTMS).